**Test plan for a hand-written Managed Agents vault client**

This plan covers a small HTTP client, written without an SDK, for the beta vault endpoints of Claude Managed Agents. Vaults hold secrets, and each secret is a credential. The tests run against a stub that records outgoing requests.

**Suite 1: vault coverage.** One test exists for each of the six vault operations: CreateVault, ListVaults, GetVault, UpdateVault, DeleteVault and ArchiveVault.

**Suite 2: credential coverage.** One test exists for each of the seven credential operations: CreateCredential, ListCredentials, GetCredential, UpdateCredential, DeleteCredential, ArchiveCredential and McpOauthValidate. A suite with only six tests has missed one.

**Suite 3: archive requests.** Each archive call must use `POST` and must add `/archive` to the resource path. The expected request lines are:

```
POST /v1/vaults/{vault_id}/archive
POST /v1/vaults/{vault_id}/credentials/{credential_id}/archive
```

**Suite 4: headers.** This suite runs over all thirteen operations, the nested credential endpoints included, and makes three assertions per request:

1. `anthropic-beta` carries `managed-agents-2026-04-01`.
2. `anthropic-version` is present (for example `2026-10-21`).
3. The API key appears either in `x-api-key` or as `Authorization: Bearer <key>`. Both placements pass.

The first assertion matters because this client builds its own requests. An SDK adds the beta header by itself on `client.beta.vaults.*` calls, so code that moves to an SDK no longer sets that header by hand.